A useful vulnerability write-up names the concrete impact, the exact file, line, function and CWE, the path from untrusted input to the dangerous operation, why the existing check fails, and a specific attack input. In an invented CWE-89 case, `name` is interpolated into SQL with `%`, the `validate_name` call in `handlers.py:38` tests only length, and `' OR '1'='1` turns the WHERE clause into a tautology that returns the full table. Saying only that code "may be vulnerable to SQL injection" falls short. This contrast is the example of the bar in the report spec of the Claude Security plugin for Claude Code.